`ContextManagement` is the field on `anthropic.BetaMessageNewParams` that configures the Claude API's beta context editing and compaction features in the Anthropic Go SDK. Its type is `anthropic.BetaContextManagementConfigParam`, and its `Edits` field is a slice of type `[]anthropic.BetaContextManagementConfigEditUnionParam`. The request is sent with `client.Beta.Messages.New`.

```go
params := anthropic.BetaMessageNewParams{
    Model:     "claude-opus-5-6",
    MaxTokens: 16000,
    Betas:     []anthropic.AnthropicBeta{"compact-2026-01-12"},
    ContextManagement: anthropic.BetaContextManagementConfigParam{
        Edits: []anthropic.BetaContextManagementConfigEditUnionParam{
            {OfCompact20260112: &anthropic.BetaCompact20260112EditParam{}},
        },
    },
    Messages: []anthropic.BetaMessageParam{ /* ... */ },
}
resp, err := client.Beta.Messages.New(ctx, params)
```